**Q: Where's the line between "a shell loop with `ant` is fine" and "time to write SDK code" for Claude Managed Agents sessions?**

The stream-and-send loop, which opens `ant beta:sessions:events stream`, posts a message with `ant beta:sessions:events send` and reads until the session goes idle or terminates, suits demos and interactive exploration. Move to the SDK once application code has to do any of these:

- react to `agent.tool_use` or `agent.custom_tool_use` events;
- reconnect after the stream drops;
- deduplicate streamed events against `events.list`.

The shell loop also stops at the first `session.status_idle`, even one that is waiting on the user. This matches the general split between the tools: `ant` manages fairly static resources such as agents and environments, while your application drives sessions through SDK calls like `sessions.create()`, `events.stream()` and `events.send()`. Both reach the same API.